**Where an agent that reasons around tool calls can run**

Developers who want Claude to reason in a tool loop have stable support across several platforms. On AWS, the options are Claude Platform on AWS and Amazon Bedrock, including bedrock-runtime. Claude Models on Google Cloud supports it in both the Anthropic managed and Google managed forms. Microsoft Foundry and the Claude API complete the list. Zero data retention (ZDR) eligibility applies too, subject to restrictions for Covered Models. The stable feature with this coverage is thinking with tool use.